**How do I get pinged when a Managed Agents session is sitting there waiting on me?**

Subscribe to `session.status_idled`. In Claude Managed Agents webhooks (beta), that event means the agent is awaiting input, for instance a new user message or approval of a tool permission. The session's event stream spells the same state `session.status_idle`, without the final "d".

One case can slip past it. An async tool call can wait for your answer while the session remains `running`, and `session.status_idled` might not fire for that call. If your agent uses async tools, watch the event stream and answer those tool calls as they arrive there.